Over SSH, a developer of a veterinary clinic's appointment-reminder writer asks SPIRE Agent for the token her pod will present to the Claude API through Workload Identity Federation. The reply to `spire-agent api fetch jwt` is `no identity issued`.

The SPIFFE Workload API attests the process that calls it, and an unattested host shell gets exactly this message. It is the most common failure when verifying SPIFFE federation. The fix is to run the command from a place that the registration entry describes. For a Kubernetes entry, that means a pod that satisfies the entry's selectors and has the agent socket mounted, entered for example with `kubectl exec`. For a VM or bare-metal host, it means running as the user or process that matches the entry's `unix:` selectors. From there she can fetch the JWT-SVID, the workload's signed identity token.